A developer supporting a jewelry brand's marketing team gets a question from a colleague: beyond campaigns and automated sequences, what can the assistant call for picking audiences, laying out emails, drafting wording and shortening links?

The team works through the Attentive MCP server, which connects an Attentive account to Claude and other AI assistants. The developer can answer with names from the tools on its Claude marketplace listing. For segments, which are audience groups, the tools include `create_segment` and `delete_segment`. For email, they include `create_email_template`, `get_email_template` and `get_email_branding_styles`. The list also has `get_creative`, along with `generate_copy` for copy and `create_short_link` for links.

The developer should add one condition from the listing: available channels and features depend on the brand's Attentive account and its enabled capabilities.